`Cache-Control` differs between full and partial tiles of the Access Transparency transparency log (beta), which the Compliance API serves at `GET /v1/compliance/transparency_log/tile/{level}/{index}`. A full tile is immutable and carries `Cache-Control: private, max-age=604800, immutable`. A partial tile, one that has not filled yet, is superseded as the tree grows, and it carries `Cache-Control: private, no-store`.